`max_items` is an optional number argument of the `anthropic_beta_bedrock_agents` data source in the Anthropic Terraform provider (public beta). It sets the maximum number of items to fetch. Leaving it unset fetches all items, and so does setting it to 0; a value of 0 does not mean an empty result. The block below fetches at most 10 agents:

```hcl
data "anthropic_beta_bedrock_agents" "limited" {
  max_items = 10
}
```